**Claude Desktop's Usage page used to show a cost estimate and now shows only token counts. We still set `inferenceModelPricing`, which I thought was enough.**

It was enough until Claude Desktop v1.44121.1 (2026-09-02), which made a breaking change. From that release, the managed configuration keys `inferenceModelPricing` and `inferenceModelPricingMultiplier` stopped turning on the Usage page's cost estimate by themselves. They apply only while `inferenceModelPricingEnabled` is `true` and are ignored otherwise. A configuration that sets either pricing key without that switch shows token counts only, which matches what you see. Add `inferenceModelPricingEnabled: true` to your configuration to get the estimate back.